The credential on a `user.message` request matters in a Claude Managed Agents (beta, header `managed-agents-2026-04-01`) session with async tools. The API rejects the event when the request uses a credential that Anthropic issued to the agent's environment, or one that Anthropic limited to one session. The status is 403 or 400. To fix the error, send the message from your application instead.